**Why does page two of project tag values fail with 400?**

*First request with `prefix=eng` works. For the second I send only `page=<cursor>`, since I thought the cursor remembered my filters. Now it's a 400.*

The filters have to be sent again. To paginate List Project Tag Values in the Claude Admin API, take `next_page` from the previous response and pass it as the `page` query parameter, together with the same `include_archived` and `prefix` that the previous request used. If either differs, the request returns `400`. In your case:

```
GET /v1/organizations/apps/project_tag_keys/{project_tag_key_id}/values?prefix=eng&page=<next_page>
```

The `page` parameter has a maximum length of 48000. This endpoint is part of the project tags Admin API, in beta for eligible Claude Enterprise organizations.